**I'm writing a loop over a project's attachments in the Claude Compliance API. Can I decode the page token and compute my own offsets?**

Don't. The pagination token for `GET /v1/compliance/apps/projects/{project_id}/attachments` is an opaque string. Clients shouldn't parse or interpret it, because its format may change without notice.

The supported pattern is to hand the token back as you received it. Each response has a `has_more` boolean, which says whether more records exist beyond the current result set, and a `next_page` field. When more records exist, take `next_page` from the current response and send it as the `page` query parameter of your next request. Repeat until `has_more` is false.